**Q: I went looking for sample code or a repo implementing SEP-2596 and found nothing. Am I missing a link somewhere?**

You aren't missing anything. SEP-2596, the Model Context Protocol feature lifecycle and deprecation policy created 2026-04-17, defines a process, so it has no reference implementation. What it called for was a set of specification edits applying the policy to the two existing informal deprecations: the HTTP+SSE transport and the `includeContext` values `"thisServer"` and `"allServers"`. Those edits were set to land directly in the specification's `draft/` directory when the SEP reached Final, with no separate implementation gate. They included registry and changelog entries for both features, an `@deprecated` schema annotation on the `includeContext` property, and a prose-only notice for HTTP+SSE.